A volunteer coordinator at a food bank, Tomasz, notices that the Zoom chat bot a friend wrote for shift sign-ups sometimes books the same person twice from one message. He suspects a bug in the sign-up logic.

The cause may lie in delivery. According to the Team Chat webhook troubleshooting guide in the partner-built Zoom plugin for Claude (in Anthropic's knowledge-work-plugins repository), Zoom Chatbot API webhooks, the notifications sent to the bot's endpoint, "can be delivered more than once." The guide's fix is to add idempotency, which means that handling the same event again produces no second effect. Its suggested method is to store processed event IDs, if they are available. Tomasz's friend can record each ID once the event has been handled and skip any incoming event whose ID is already stored.